# New contributor questions about anthropic-sdk-typescript

The answers below follow the `CLAUDE.md` of anthropics/anthropic-sdk-typescript, the repository of the official TypeScript SDK for the Claude API.

**Can I tell generated code by its file?**
No. The bulk of the repository is generated from the OpenAPI spec and hand-written code sits on top, often inside generated files as methods, imports or whole blocks. Those files carry no marker comment.

**Should I add comments to make ownership clearer?**
The guide says not to add any comment that labels code as hand-written or as generated. If such a comment is in a block you are editing anyway, remove it.

**Are these rules special to TypeScript?**
Those under "Rules every generated repository shares" don't depend on the language, and the SDKs for this API in other languages carry the same text.

**Who writes `CLAUDE.md`?**
The generator writes everything in it except "This repository's own rules". It also produces `REVIEW.md` and workflows under `.github/workflows`. Edits to a workflow tend to conflict with the next codegen push, so avoid them.

**Which files stay out of my commits?**
Don't commit `.stats.yml`, `scripts/mock-spec.json.gz` or any other file that only the generator writes, because they conflict with the next codegen push.

**Where do tests for a platform package go?**
They belong in `packages/<name>-sdk/tests/`.

**Do tool-runner end-to-end tests call the real API?**
They do so only when `NOCK_RECORD=true` re-records their fixtures. Otherwise they replay decompressed `nock` fixtures from `tests/lib/tools/nockFixtures/`.

**How should I name things?**
Use API terms (`tool`, `input_schema`, `run`), and add a date suffix to a versioned tool's factory, as in `betaAgentToolset20260401`. Write `middleware` even for a list, matching the client's `middleware` option and `applyMiddleware`, and never write `middlewares`.